**Direct resources and templated resources in MCP**

Resources, the Model Context Protocol (MCP) feature through which a server exposes data to clients, come in two types.

- **Direct resources** have static URIs that don't change, like `docs://documents`. They are used for static data.
- **Templated resources** have URIs that contain parameters, like `docs://documents/{doc_id}`. They are used for parameterized queries.

The URI is what tells the two apart: a templated resource has a parameter in curly braces, and a direct resource has none.